**Can an organization see or export its Users' Claude conversations?**

Conversation history and other data that Users submit may be accessed and exported by the customer organization when the account is on a Team or Enterprise plan. A person chatting with Claude through such an account is therefore submitting data that the organization may retrieve. These plans belong to Claude for Work, Anthropic's commercial offering in which the customer is the Controller of the data its Users submit.